**Can I set up Claude Tag so it behaves differently just for me in Slack?**

Not on a per-person basis. Claude Tag is customized per scope, and a scope is a channel, a workspace, or your whole organization. Individual users don't get their own configuration. What you can do is give different channels different setups: one channel might have access to GitHub and instructions to post terse status updates, while another has access to Drive and a different output format. It's the same agent in both places, working according to the settings of the scope it's in. If you want a particular style of help, the place to set it is the channel where you work, and everyone in that channel will share it.